**Briefing: Maintainability and Performance in Claude Code Plugin Layouts**

*Where the guidance comes from.* The plugin-dev plugin in Anthropic's anthropics/claude-plugins-official repository on GitHub has a skill named plugin-structure. One of that skill's references, `component-patterns.md`, describes ways to arrange a Claude Code plugin's components (commands, agents, skills, hooks and the like) and finishes with a set of best practices. Those practices fall under five headings, in this order: naming, organization, scalability, maintainability and performance. This briefing compares the last two.

| Area | Recommendation | What it means |
|---|---|---|
| Maintainability | Consistent patterns | Use the same structure throughout the plugin |
| Maintainability | Minimize nesting | Keep directory depth manageable |
| Maintainability | Use conventions | Follow community standards |
| Performance | Avoid deep nesting | Deep nesting impacts discovery time |
| Performance | Minimize custom paths | Use the defaults when possible |
| Performance | Keep configurations small | Large configs slow loading |

*Terms.* Discovery is what Claude Code does at startup when it looks for a plugin's components. Custom paths are directories listed in the plugin's `plugin.json` manifest, as opposed to the default locations.

*The overlap.* Directory depth is the one subject that appears under both headings. As a maintainability matter, the aim is a depth that stays manageable. As a performance matter, the stated cost is the time taken to discover components.

*The differences.* The remaining maintainability items concern uniformity, both within the plugin and with community standards. The remaining performance items concern configuration: a preference for default paths over custom ones, and small configs, because large ones load more slowly.